The virtual-agent skill of the Zoom plugin for Claude describes the Zoom Virtual Agent lifecycle in seven steps:

1. Provision the bot flow and campaign/entry configuration.
2. Embed the SDK snippet and supply runtime config.
3. Wait for readiness, then register event callbacks.
4. Start or show the engagement.
5. React to events.
6. For mobile wrappers, forward bridge events.
7. End the session and detach handlers.

The sixth step applies only to mobile wrappers.